# Design note: one builder for every `tool_result` block

Our service calls the Claude Messages API with async tools, so a custom tool's call may get a running result (`status: "running"`) and later results, known as late results. Several 400 errors depend only on the contents of a single `tool_result` block, so one builder will enforce the rules below.

**`status` without `is_error`.** The builder never emits both fields. The API answers such a block with `` `status` and `is_error` cannot be sent together ``, and `is_error: false` triggers it too. Failure is expressed as `status: "failed"`. We assemble these blocks ourselves wherever an SDK helper would set `is_error` for us.

**Failures carry a text explanation.** Two constraints apply to a result with `status: "failed"` or `is_error: true`:

* `content` must be present and non-empty, stating what failed. Otherwise the error is ``content cannot be empty if `is_error` is true``.
* Every block must be text. An image or any other type gives ``all content must be type `text` if `is_error` is true``.

**`tool_reference` blocks stand alone.** Text, an image, or a document next to them returns `cannot be mixed with other content`, so the builder removes those other blocks. In a running or late result, the API reports ``a `tool_result` that holds a `tool_reference` block`` instead.

**Consequence for scheduling.** Tools that can return `tool_reference` blocks don't go through our async path. We let each one finish and answer its call once, with a final result that has no other blocks in it.